**Q: My teammate says impressions and reach on social are two names for the same number. Does the performance-report skill in Anthropic's marketing plugin treat them that way?**

It keeps them separate. The skill, published in the knowledge-work-plugins repository, counts impressions as the number of times content was displayed and reach as the number of unique users who saw it. The difference matters because the rates use different denominators. Engagement rate is (likes + comments + shares) / reach and indicates content resonance. Share/repost rate is shares / reach and indicates virality and advocacy. Social click-through rate uses impressions instead: it is link clicks / impressions.